**Q: My subagent definitions are too big to paste after `claude --agents`. I tried giving it a file path and Claude Code refused. Is that not supported?**

A file path is supported, but only in non-interactive mode. There, the `--agents` flag accepts the path to a JSON file containing the same object you would otherwise pass inline, which is meant for definitions too large for the command line:

```bash
claude -p --agents ./agents.json "Review my changes"
```

Check two conditions. An interactive session refuses a file path, so the flag needs inline JSON there. The file form also requires Claude Code v2.1.281 or later.